The icd10-cm-skill in Anthropic's Claude for Healthcare plugin describes when a symptom gets its own ICD-10-CM code. If the patient came in for the symptom and the visit ends with no established diagnosis, the symptom is the first-listed diagnosis (the reason for the visit), as with low back pain M54.5x or joint pain M25.5xx. The skill calls this the only time a symptom is coded. A symptom that accompanies a coded diagnosis is part of that diagnosis and is never coded separately: headache with a coded neck injury, dizziness with coded vertigo, fatigue with coded anemia.